**Q: Our company hasn't enabled Claude Science. How do I ask for it, and where should I tell our Owner to look for my request?**

If your organization hasn't set up Claude Science and allows requests for it, go to claude.ai/science and select **Request access**. That asks an Owner, the role that turns on Claude Science for Team and Enterprise plans. On a Team plan, Claude may also offer **Request access** in a chat on your computer.

Tell your Owner to open **Organization settings** and find the **Requests** tab, which appears under **Notifications** or **Home**. The direct link is claude.ai/admin-settings/notifications?tab=requests. This route depends on your organization allowing requests for Claude Science.